Claude Managed Agents, a beta feature, is eligible for neither HIPAA nor zero data retention (ZDR), aside from self-hosted Managed Agents under Legacy ZDR on the ZDR side. Developers checking which API requests this affects should look at three paths. The status applies to agents at `/v1/agents`, sessions at `/v1/sessions` and environments at `/v1/environments`.